**Events stopped reaching one of our Anthropic organization webhook endpoints. How do I tell whether it was switched off, and can I just keep making replacements?**

Get the endpoint through the Admin API under `/v1/organizations/webhooks` and read two fields. `state` is either `enabled` or `disabled`. `disabled_reason` says why Anthropic disabled the endpoint, and it's empty otherwise. Anthropic doesn't notify you when it disables one, so check regularly.

Replacements are limited. With organization webhooks (beta, Claude API), an organization can have up to 32 endpoints, and disabled ones still count toward that total. Every disabled endpoint you leave in place continues to occupy one of the 32 slots.